**I've used `/rest/agile/1.0/` for years. I assume it's still the recommended way to list the issues in a sprint or on a board?**

Not for listing issues. According to the Jira API reference in the jira-api skill of Anthropic's claude-tag-plugins repository, the `GET` issue-list endpoints for boards, backlogs, sprints and epics are deprecated. The reference directs callers to the enhanced equivalents under `/rest/software/1.0/`, which are token-paginated.

Jira Cloud's board, sprint and epic endpoints do live under `/rest/agile/1.0/`, and the deprecation notice covers the `GET` issue lists specifically. The Agile endpoints paginate with `startAt` and `maxResults`. Their results appear under `.values`, except for issue lists, which put results under `.issues`.